Management presentations, financial statements, valuation reports, legal opinions, waivers of notice and consents are common exhibits to board minutes. Their labels follow order of appearance, so the first one to appear is Exhibit A, the second is Exhibit B and the third is Exhibit C. Both the list and the ordering rule are part of the drafting notes that Claude is given in board-minutes, a corporate-legal plugin skill in Anthropic's claude-for-legal GitHub repository.